**Dozens of policies, and one of them is responsible**

A contractor has inherited a hospital supplier's Windows domain. Claude Desktop shows **A Windows security policy is blocking Claude's workspace**, and he is clicking through Group Policy Objects one at a time to find the culprit.

Claude's virtual machine needs the **Log on as a service** right for its `NT VIRTUAL MACHINE\Virtual Machines` group, and a `gpresult` report shows which Group Policy Object sets that right for a device. In an elevated Command Prompt on an affected device, he runs this and opens `gpresult.html` from the current folder:

```
gpresult /scope computer /h gpresult.html
```

An Arm64 device needs a different command, because Microsoft says that on Arm64 versions of Windows only the `SysWOW64` copy of `gpresult` works with `/h`:

```
%windir%\SysWOW64\gpresult.exe /scope computer /h "%USERPROFILE%\gpresult.html"
```

There he opens `gpresult.html` from the `%USERPROFILE%` folder instead.